**Who decides who pays, request by request?**

The payer for Claude usage in an app was chosen one request at a time by the developer, while the customer could limit or end the arrangement. From the Claude Console, a customer could cap spend for the app or unlink the app. The developer's choice applied once the customer's Claude organization was linked, and it went on every call to `/v1/chat/completions` or `/v1/messages` as `billing_policy`. This division of control describes Linked billing as launched in beta on November 17, 2026, with the beta header `user-profiles-billing-2026-10-01`.